Editing the top-level `system` field mid-session changes the very beginning of the prompt and invalidates the prompt cache for everything after it. The Claude Messages API offers another route on select models: leave that field alone and add the new instruction to the `messages` array, at the spot where it should begin to take effect, as an entry whose `role` is `"system"`. With content, the entry cannot be first in the array; directly after a `user` turn at the end of the array is a valid spot. This is a mid-conversation system message.